Primary owner and organization owner differ in how much they can put on an Enterprise Admin API key, the credential that programs use to manage a Claude Enterprise organization. The primary owner has no restriction and can select any scope. The organization owner faces two limits: the scopes must be Compliance API scopes, and the key must be for that owner's own organization. Creating such a key requires one of these two roles.